**I'm used to sending `model` and `system` with every request. I planned to put them at the top level of my Claude Managed Agents session creation call. Is that where they go?**

No. In Managed Agents (beta), `model`, `system`, `tools`, `mcp_servers` and `skills` are fields of the agent, the reusable object that a session refers to. They aren't top-level fields on the CreateSession request.

If one session needs different values, set its `agent` field to the `agent_with_overrides` form. That form can override any of those five fields, and the changes are local to the session:

```json
{
  "agent": {
    "type": "agent_with_overrides",
    "id": "agent_abc123",
    "system": "Review only the auth module."
  },
  "environment_id": "env_abc123"
}
```

With a string ID or a `{type: "agent", id, version}` object, the values come from the agent itself.